**Private CA, self-hosted Claude Managed Agents, Kubernetes. New ConfigMap or not?**

That depends on whether `server.trustedCA.configMapName` is already set. If it is, add your certificate authority's certificate to the `ca.pem` in that existing ConfigMap, because other connections can use it.

If the value isn't set, create a ConfigMap from your `ca.pem` file:

```bash
kubectl -n cma-server create configmap cma-trusted-ca --from-file=ca.pem
```

Then set `server.trustedCA.configMapName` to `cma-trusted-ca`. In both cases, finish by restarting the self-hosted Claude Managed Agents server, using the Kubernetes procedure for applying a change to the settings file. The restart fails a risk detection check that is running.